While comparing shopping plugins for his team, office manager Milan Perera keeps a table of what each one can do, and he wants the exact names of any tools that handle requests to spend money. The Shop plugin for Claude, found at claude.com/marketplace/plugins/shop, lists five such tools among the operations it makes available:

```
create_spend_request
get_spend_request
update_spend_request
cancel_spend_request
complete_spend_request
```

Going by their names, the five cover creating, getting, updating, canceling and completing a spend request. Among Shop's tools, this is the only group with a cancel operation; its cart and checkout groups have none. Milan can record these five separately from Shop's checkout tools, which include `create_checkout` and `complete_checkout`, and from its catalog tools such as `search_catalog`.